**Could someone paste one complete, valid transcript for an eval made with the claude-api skill? I learn faster from a real sample than from a spec.**

Evals built with `/claude-api build-eval` store each case's full conversation in `traces/<id>_rep<k>.json`. The file is a JSON list of turns in conversation order. This one covers a question that needed a single tool call:

```json
[
  {"role": "system", "content": "You are a helpful trading assistant."},
  {"role": "user", "content": "What's AAPL trading at?"},
  {"role": "tool_call", "name": "get_quote",
   "content": "{\n  \"symbol\": \"AAPL\"\n}",
   "thinking": "Need the current price."},
  {"role": "tool_result", "content": "{\"price\": 187.42}"},
  {"role": "assistant", "content": "AAPL is trading at $187.42."}
]
```

All five allowed `role` values appear: `system`, `user`, `tool_call`, `tool_result` and `assistant`. Every turn has `role` and `content`, while `thinking`, `name` and `attachments` are optional.